Space administrators in Contentful can review and update tool permissions for AI clients without touching code, according to the Claude marketplace page for the Contentful MCP plugin. Those permissions decide which Contentful tools are available to the clients. The purpose-built UI where this work happens is the Admin Dashboard, one of three listed features of the Contentful Remote MCP App.